Claude Platform on AWS, Claude Models on Google Cloud (Anthropic managed) and the Claude API were all given January 22, 2027 as the retirement date for Claude Opus 4.5 in Anthropic's notice of November 23, 2026. The fourth Anthropic-operated platform, Microsoft Foundry, was the only one with an exception. On Foundry, an Azure subscription that sent requests to `claude-opus-4-5-20251101` before January 22, 2027 received a later date of February 22, 2027. Every other Azure subscription stayed on January 22, 2027.